Real estate work done in TurboOffice from Claude is divided among skills by subject. Questions about the user's own account go to account, and a deal's pricing or agreement period goes to agreement-terms. Pricing a home from nearby sales falls under cma, changes to an existing offer under contract, stages and list prices under deal, and disclosures or addenda from the brokerage's library under forms. These six skills appear on the Claude marketplace listing for the Turbooffice plugin.